**An exported variable is there, then it isn't**

One script exports a variable, a second script sees it, and a later call finds it missing. All of this fits how Claude Managed Agents behaves with async tools in a cloud environment. State such as environment variables and the current directory may carry over, yet a restart is possible at any moment, so nothing should rely on it. The same arrangement explains a command that sits waiting behind another: every script on the thread shares that thread's `bash` shell.